**PDF support on Claude Platform: availability and data handling**

PDF support lets Claude answer questions about the text, pictures, charts and tables in a document. It is part of every Claude model, and it is always on in the Messages API and in Managed Agents. On the Claude API, Claude Platform on AWS, and Claude Models on Google Cloud (Anthropic managed), both interfaces offer it for all models, and none of the three lists a limit on how the PDF is sourced.

Two data handling programs apply to the feature, and they carry different conditions.

The first is zero data retention (ZDR). PDF support is eligible for it, with the qualification that restrictions apply to Covered Models. The applicable endpoint is `/v1/messages`.

The second is HIPAA eligibility, where the condition concerns how the file travels. A PDF sent inline through the Messages API is eligible. The same PDF sent through the Files API, where it is uploaded first and then referenced by `file_id`, is not.

In a request, the difference shows in the `source` of the `document` block. These Python fragments give both forms, where `pdf_data` is the base64-encoded file and `file_upload` is the result of `client.files.upload`:

```python
# PDF data carried inside the Messages API request
{
    "type": "document",
    "source": {"type": "base64", "media_type": "application/pdf", "data": pdf_data},
}

# PDF referenced through the Files API
{
    "type": "document",
    "source": {"type": "file", "file_id": file_upload.id},
}
```

A platform permitting a source type and that source type being HIPAA eligible are separate matters. The Claude API accepts the `file_id` form, yet PDFs sent that way fall outside HIPAA eligibility.